The Onshape vendor MCP server, at `https://fs-mcp.labs.onshape.app/mcp`, is an Onshape Labs app. According to `known-systems.md` in the Claude for Manufacturing plugin, adding it means opting in to Onshape Labs, opening the Onshape App Store, finding FeatureScript MCP Server and clicking Subscribe. Sign-in is automatic, with nothing to generate, and any subscription cost is unconfirmed because it is not stated publicly. No skill in the plugin uses it, since `design-space-explore` and `rfq-to-quote` are built on Autodesk Fusion; connecting Onshape enables nothing today, and the file tells Claude to say so.